Discoverability is the setting that controls organization discovery in Claude, the feature through which people signing up with a work email address find and join their company's organization. Its default depends on the plan and on whether the organization is new. New Team plan organizations have it on, and admins see the option pre-selected during plan onboarding. New Enterprise plan organizations have it off. Existing organizations also have it off, and their admins can enable it from settings at any time. Organization discovery is unavailable when single sign-on (SSO) is enabled.